Two paralegals at a law firm on Claude Enterprise compare notes and find they have different Claude caps, though no admin ever set a number for either of them. The developer maintaining the firm's staff directory app wants to understand how that happens before displaying caps there.

In the Spend Limits API, every member has an effective spend limit, resolved from a hierarchy of scope levels. A per-user override, when one exists, applies to that member. Without one, the member inherits the limit configured for their group (if the organization uses group-based limits), for their seat tier, or as the organization-wide default.

The two paralegals may simply be inheriting from different levels. The directory app should show the resolved value from `GET /v1/organizations/spend_limits/effective`, whose `source` field names the level involved. The API is limited to Claude Enterprise organizations.